# The `.env` file of self-hosted Claude Managed Agents, line by line

When self-hosted Claude Managed Agents runs under Docker Compose (a development setup), the stack's secrets come from `.env`, which sits in the same directory as `docker-compose.yml`. This command creates it:

```bash
(umask 077; set -C; cat > .env) <<EOF
CMA_PG_USER=cma_server
CMA_PG_PASSWORD=$(openssl rand -hex 32)
ANTHROPIC_API_KEY=sk-ant-...
CMA_SERVER__API_KEY=$(openssl rand -hex 32)
CMA_STORE__CREDENTIALS_ENCRYPTION_KEY=$(openssl rand -base64 32)
EOF
```

Run it only when no `.env` exists. A file left by an earlier run stays as it is, and you skip the command.

**`CMA_PG_USER`** gives the name of the PostgreSQL role, `cma_server` here. It looks like the least important line, yet the stack refuses to start when it is missing.

**`CMA_PG_PASSWORD`** is the database password, produced by `openssl rand -hex 32`.

**`ANTHROPIC_API_KEY`** is the one value that needs a human. Open the file in an editor and put a Claude API key, created in the Claude Console, in place of `sk-ant-...`. The server presents this key when it makes model calls.

**`CMA_SERVER__API_KEY`** is a second, unrelated credential: the server API key. Your applications send it to your self-hosted server. It is also generated with `openssl rand -hex 32`.

**`CMA_STORE__CREDENTIALS_ENCRYPTION_KEY`** encrypts the secrets that the server stores. Its generator differs from the other two: `openssl rand -base64 32`.

Of the five lines, one is a fixed name, three are generated as the file is written, and one is edited by hand. The two lines ending in `API_KEY` are easy to confuse. The first is for the server's outgoing model calls, and the second is for requests arriving at the server.